A failed workflow, or an integration that burned through a lot of tokens for nothing, deserves to be shown as much as a success does. For people to feel comfortable doing that, every team needs channels and forums of its own for discussing both wins and shortcomings with AI tools. This is the mindset that DoorDash co-founder Andy Fang said he has tried to encourage across his organization, as he told Claude Code's creator, Boris Cherny, in an Office Hours conversation.